An integration developer at a call center receives a feed of new agents with names and email addresses but no passwords. Her Node.js job must create Zoom accounts that work right away.

The example function `createUserAutoActivate`, from the "User and Meeting Creation Chain" guide in the Zoom plugin for Claude (`anthropics/knowledge-work-plugins`), fits this input. It posts to `https://api.zoom.us/v2/users` with the action `autoCreate`, which makes the user active immediately. The user type defaults to 2 (Licensed), which the guide notes is required for `autoCreate`. When no password is supplied, the function generates one:

```javascript
type: userInfo.type || 2,  // 2=Licensed (required for autoCreate)
```

```javascript
password: userInfo.password || generateSecurePassword()
```

```javascript
function generateSecurePassword() {
  const crypto = require('crypto');
  return crypto.randomBytes(16).toString('base64') + '!Aa1';
}
```

The helper takes 16 random bytes from Node's `crypto` module, encodes them as base64 and appends the suffix `!Aa1`.